**API key, AWS credentials, Google Cloud credentials: unchanged by self-hosting**

An API key, AWS credentials, or Google Cloud credentials are what an application uses to call Claude Managed Agents (beta), and whichever one you have keeps working after a switch to a self-hosted sandbox. The switch adds a credential for a different party. The worker, the program you run to execute tool calls, authenticates with an environment key generated in the Claude Console. Workers on Claude Platform on AWS and Claude Models on Google Cloud (Anthropic managed) are the exception: they don't use an environment key.